OffDeal, an AI-native investment bank, saw its failed API calls from context overflow drop to zero overnight after it moved to the Claude Agent SDK. Context overflow, where a request exceeds the amount of text a model can accept, had been a persistent source of broken workflows at the firm. "We basically never ran out of tokens after that," CEO and founder Ori Eldarov said in Anthropic's case study. "We just stopped getting that error."